A game developer on a paid plan could see Fable 5.1 in Claude Code but not Fable 5.2. Her installation was version 2.1.255, which explains the gap, because each Claude Fable model has its own minimum Claude Code version.

Claude Fable 5.2 needs Claude Code 2.1.321 or later. Claude Fable 5.1 needs 2.1.255 or later, and Claude Fable 5 needs 2.1.170 or later. Her version meets the requirement for the two older models and falls short for the newest, so she should update to 2.1.321 or a later release, which satisfies all three minimums. If the model is still missing on a Team or Enterprise plan, her organization may not have enabled it.